**Doesn't the browser tool in claude-quickstarts computer-use-best-practices just use pyautogui to click around a visible browser window, like the desktop tool?**

It doesn't. In `computer_use/tools/`, `browser.py` drives headless Chromium through Playwright. pyautogui belongs to `computer.py`, which does screen control and includes zoom and key aliasing.

A third file, `batch.py`, implements `computer_batch` and `browser_batch`. These batch tools let the model chain predictable actions in a single turn, which can meaningfully reduce latency and cost on workloads where the model can confidently plan several steps ahead. The demo nudges toward batching with `BATCH_REMINDER`, appended after a lone single-action call. Because the agent has full control of the mouse, keyboard and screen with no safeguards, Anthropic strongly discourages running it outside a virtual machine.